Enterprise Managed Auth for Claude connectors, available on Team and Enterprise plans, rests on two specifications. The flow itself is defined by the MCP enterprise managed authorization extension. The identity assertion, the signed JWT that Claude presents to a connector's authorization server in exchange for an access token, is based on the Identity Assertion JWT Authorization Grant, abbreviated ID-JAG.